**I set `detail` on my image parts and attach documents as `file` parts. Which of those carries over to Claude with the OpenAI SDK?**

The images go through, but neither habit carries over. For `user` messages in Claude's OpenAI SDK compatibility layer, the `url` of an `image_url` part is fully supported, while its `detail` sub-field is ignored. A `file` part is a harder failure: the request returns a 400 error, and so does one containing an `input_audio` part. Plain string content and `text` parts are fully supported, and a `name` on the user message is ignored. For documents, the native Claude API offers PDF processing as part of its full feature set.